Vulcan Technologies applies AI to regulatory analysis, and Anthropic's November 2025 article on YC startups credits that analysis with a concrete result in Virginia. By identifying redundant and duplicative regulatory requirements, it helped reduce the average price of a new home in the state by $24,000. The article puts the savings to Virginians at over a billion dollars annually.